`AsyncAPIResponse` is the class that `.with_raw_response` returns on async clients in the `anthropic` Python SDK 1.x. Its body-reading methods `parse()`, `json()`, `text()` and `read()` are coroutines, so each call needs an `await`. This breaks 0.x async code, which called `parse()` with no `await`. On the sync client, `raw.parse()` is written the same way in both versions.

```python
# 0.x, async client
message = raw.parse()

# 1.x, async client
message = await raw.parse()
```